**Q: My app summarizes whatever PDFs people upload. Some are two pages, some are 500. A few requests blow up and others cost more than I'd like. Is there a way to check before I call Claude?**

Yes. The Claude API offers token counting, which tells you how many input tokens a request contains before you send it. Tokens are the pieces a model splits text into, and they determine both whether a request fits the model and what it costs. Your situation is the one token counting is built for: request length you can't predict. Count each request first, then stop any that won't fit the model or would cost more than you want to spend on one summary. A request that's too long for the model fails, and longer requests cost more.